Nadia maintains an internal question-answering tool for a hospital maintenance team. Searches phrased loosely, such as "why does the boiler keep shutting off," work well, but a question containing an exact part number often returns passages about the wrong equipment. Her tool uses vector embeddings only.

A hybrid search RAG pipeline, taught in Claude Academy's "Claude with Amazon Bedrock" course, fits her problem. RAG means retrieval-augmented generation, where relevant text chunks are retrieved to answer a question. The pipeline sends the user's question through two searches in parallel: semantic search, which uses vector embeddings, and lexical search, which uses BM25. It then merges the two sets of results. Vector search contributes semantic understanding, while BM25 contributes precise keyword matching, so the merged results are more accurate for both her loose questions and her part numbers.